**Check the private networking before relying on internal ingress for Claude Gateway**

Before depending on internal ingress to serve on-prem clients, an operator should confirm that three things already exist: a Private Service Connect endpoint, a Cloud DNS private zone for `run.app`, and routing from on-prem to the endpoint. Responsibility for them sits with the operator or network team, and Cloud Run will not build them. Because such networking is normally handled centrally in the network/hub project, it is absent from what `terraform apply` creates. This advice comes from the README of the Claude Gateway Terraform module for Cloud Run in anthropics/claude-code.